Noah was given responsibility for Claude in several Slack channels over a few weeks and keeps a sticky note listing which ones. He also tried to adjust a company-wide setting and couldn't.

As a Claude Tag channel manager (the Enterprise plan role for setting up Claude in specific channels without being an Owner), Noah can drop the note. His assigned channels appear at `claude.ai/admin-settings/claude-tag`. On that same page, organization and workspace settings are read-only for him, which explains the setting he couldn't change. Those settings stay with Owners, who on the Enterprise plan can delegate most of them through the **Claude Tag Admin** permission.

Whoever adds a channel manager should tell that person when they add them.